# Decision guide: hardening sandbox nodes on EKS, GKE or your own cluster

For Claude Managed Agents self-hosted sandboxes, the Helm chart `cma-sandboxes` requests gVisor, the layer that separates model-authored commands from the node's kernel. It cannot configure the nodes. Which controls you apply depends on the platform.

**Which controls apply everywhere?**
- Use a dedicated, tainted node pool for sandboxes, with the dispatcher and all other workloads elsewhere.
- Limit the node IAM role or service account to pulling images and writing logs.
- Update gVisor and the node kernel regularly, since a bug in one of them is what a sandbox escape is.
- Review `egress.clusterCIDRs` after any change to the cluster's IP ranges.

**How do you protect the node's credentials?**

| Platform | Control |
|---|---|
| EKS | Instance metadata hop limit of 1, IMDSv2 only, which holds even if a policy slips |
| GKE | Metadata concealment or Workload Identity |

**How do you keep sandboxes off node ports?** NetworkPolicy is not an option, because it cannot block a sandbox's connections to ports a node listens on. The kubelet there asks for credentials and sshd is there too, but the larger exposure is node agents from DaemonSets. They usually tolerate the pool's taint, and many accept connections without authentication.

- If you control node boot, as with an EKS node group on your own launch template or your own Kubernetes, install `iptables` and `ip6tables` rules that drop new pod connections to the node. Load them at every boot before the kubelet starts.
- If you run on GKE, you do not control boot, and Dataplane V2 leaves the ports of every node reachable. Keep DaemonSets whose agents listen without authentication out of the cluster, or at least out of the sandbox pool.